`3.0.0-alpha` releases of the MCP tunnel chart in Claude Enterprise show up on the tunnel's page as the text "Use connect tokens for this tunnel" or as a **Beta token**, and they follow the alpha-release upgrade. The same signs appear for a tunnel on release 3.0.0 or later that was upgraded from alpha, and that tunnel follows the standard upgrade to a new release. In both cases, decide by the banner or token instead of the **Beta** badge, and work through the research-preview upgrade checks first.